A single request gives a returning verifier both the newest signed log state and the evidence linking it to the past. Say the saved tree size is 120 and the checkpoint in the reply reports 135. The tree is larger, so the verifier validates the accompanying proof, following RFC 9162, from size 120 and its stored root hash to size 135 and the new root hash. The reply that bundles the two is the consistency proof response of the Access Transparency transparency log, a beta feature of the Compliance API.